**`isn't valid JSON` in Claude Code's model default notice**

The reason `isn't valid JSON` can follow the file path in Claude Code's "couldn't save it as your default" notice, which appears after you pick a model with `/model`. It means the user settings file on disk, `~/.claude/settings.json`, doesn't parse. Claude Code leaves the file untouched rather than overwrite content it can't read back, so the pick applies to the current session only. Fix the syntax error, then switch models again.